**Do I write a resource block before importing a Claude Tag channel?**

*A Terraform veteran asks:* My habit is to hand-write the resource and import into it afterward. Same routine for a Slack channel already set up in Claude Tag?

*Answer:* Skip the resource block. Find the channel's `slch_` ID, which is Claude Tag's identifier rather than Slack's, and write an `import` block instead:

```hcl
import {
  to = anthropic_beta_claude_tag_slack_channel.incidents
  id = "slch_011CZkZmRt4vNq8sHbYw2KdX"
}
```

Importing preserves the channel's stored settings, and `terraform plan -generate-config-out=channel.tf` then writes the resource block for you. A workspace follows the same pattern with an `anthropic_beta_claude_tag_slack_workspace` address and the `slws_` ID that List Slack Workspaces returns. These resources in Anthropic's Terraform provider call the Claude Tag API, a beta for Claude Enterprise organizations only.